**How are study titles built in the Synopsis from Anthropic's clinical-trial-protocol skill?**

The skill, in the anthropics/healthcare repository, asks Claude for a full title with five parts. It includes the study type (for example "A Randomized, Double-Blind, Placebo-Controlled"), the phase, the intervention name, the indication and the population (for example "in Adults with [Condition]"). The phase depends on the kind of intervention: a drug study says "Phase 2" or "Phase 3", while a device study may omit the phase or use "Pivotal".

Two neighboring rows of the Synopsis table follow fixed rules as well. The Short Title is a brief version of 50 characters or less, and the Protocol Version and Date row reads "Version 1.0 Draft" along with the current date.